**Q: I'm building my first plugin for our company's Claude marketplace. Can I call it "Deployment Tools" so it looks nice in the list?**

That can't be the plugin's name, but it can be what people see. In organization plugin marketplaces on Claude Team and Enterprise plans, a plugin name must be lowercase words separated by hyphens, with a maximum length of 64 characters. Yours would be `deployment-tools`.

For a readable label, set a `displayName` as the plugin's author. The catalog then shows that name in place of the slug, which is the hyphenated form. A plugin with no `displayName` shows its slug, so members would see `deployment-tools`.